# Two kinds of access to Claude artifacts: role capabilities and sharing levels

On Claude Enterprise plans, what a person can do with artifacts depends on two separate things. A capability is a switch in the person's custom role, set by an admin. A sharing level, such as Contributor or Editor, is given when one artifact is shared with that person.

## Capabilities

Alongside the general Artifacts capability, custom roles offer narrower ones:

- **Design, Docs, Slides, Data, and Motion** each allow starting artifacts from the template of the same name.
- **Sheets (beta)** allows starting spreadsheets with formulas and formatting that the user and Claude edit together.
- **Whiteboards (beta)** allows starting boards where a team and Claude sketch and arrange ideas.
- **Design systems** allows creating and editing design systems.
- **Claude Design [standalone]** gives access to standalone Claude Design at claude.ai/design.

## The Contributor level

Contributor sits below editing. Someone at this level can use the artifact, save what they enter in it, and leave comments, while the artifact itself stays unchanged by them.

## Where the two meet

Contributor is the ceiling for anyone whose role lacks the Artifacts capability. Suppose a colleague shares an artifact with such a user as an Editor. The user gets Contributor access at most, so they can open the artifact, comment on it, and change its data. They can't create, edit, publish, or share artifacts, and they may see "New artifact" grayed out on the web and in Claude Desktop, with the tooltip "Contact your admin to request access to this feature." A user shared at a lower level keeps that lower level.